An IT lead at a life sciences company keeps an inventory of every add-on that staff use with Claude. For each one she records exactly which functions it exposes, by name. A research team has just asked for the drug and trial intelligence connector powered by Springer Nature, so she needs its entry.

That connector is AdisInsight, and it provides seven tools:

- `search_drugs`
- `get_drug`
- `search_trials`
- `get_trial`
- `search_drug_companies`
- `search_trial_companies`
- `generate_chart`

Going by their names, the tools fall into groups. Two concern drugs (`search_drugs` and `get_drug`), two concern trials (`search_trials` and `get_trial`), two search for companies (`search_drug_companies` and `search_trial_companies`), and one, `generate_chart`, produces charts. Four names begin with `search_`, two begin with `get_`, and one begins with `generate_`. She records all seven under AdisInsight in her inventory.